**build-mcp-app**

`build-mcp-app` is one of the three skills in the MCP Server Dev plugin for Claude. It adds interactive UI capabilities to an MCP (Model Context Protocol) server. These include form widgets, searchable pickers, confirmation dialogs, charts, and live-updating status displays. The interface elements are rendered directly in chat, and they appear there via sandboxed iframes.